Archive and delete are the two ways to retire a vault (an end user's collection of credentials) or a single credential in Claude Managed Agents, where vaults are in beta. Archive purges the secrets and retains the record, which makes it the right operation when you need an audit trail. Delete is a hard delete: the record itself is not retained, so nothing is left to review afterward.